**Q: I just installed Anthropic's Small Business plugin and want to run payroll with it. What will it ask me before it touches any data?**

The plugin's payroll-prep skill, published in the GitHub repository anthropics/knowledge-work-plugins, has a timesheet intake reference that tells Claude to confirm four things before pulling anything. The first is the period start and end, given as inclusive dates. The second is the pay date, meaning the day the money actually lands. The third is the pay frequency: weekly, biweekly, semimonthly or monthly. The fourth is who is in this run, which can be the hourly crew, the salaried staff, or both. Having those four answers ready lets the data pull begin.